**`message_list` in the Claude Cookbook vision-with-tools recipe (Python)**

`message_list` is the value passed as `messages` to the Claude API in the "Using vision with tools" recipe. It contains one user message whose `content` is a list of two blocks. The image block comes first, followed by a text block with the instruction. Here `base64_string` represents the encoded PNG of the nutrition label.

```python
message_list = [{
    "role": "user",
    "content": [
        {"type": "image", "source": {
            "type": "base64", "media_type": "image/png", "data": base64_string}},
        {"type": "text",
         "text": "Please print the nutrition information from this nutrition label image."},
    ],
}]
```